**Linking the app owner's own organization to its Linked billing app: allowed, and does it last?**

It's allowed before launch. Until a Linked billing app (beta, Claude Platform OAuth) is live, a test user can link the organization that owns the app, provided they hold the Admin or Billing role there.

One condition narrows the window. If Anthropic has limited your organization to billing customers, a link to the owning organization works only while the app's status is **Testing**, meaning unpublished. After you publish, requests billed through that link get `linked_billing_required`. An organization under that limit should expect any test scripts that bill through the link to start failing at publication, without waiting for the app to become **Active**.